**Q: What's the difference between `benign` and `undetermined` on a review case in Claude's beta Compliance API? They both sound like "nothing found" to me.**

They say different things. Both are values of `BetaComplianceReviewPolicyCategory`, Anthropic's label for why messages were flagged in the Claude platform's beta Compliance API. The value `benign` means reviewed and found within acceptable use. The value `undetermined` means that the reviewed records do not support a category judgment. So `benign` is a finding that the use was acceptable, while `undetermined` reports that the records didn't allow a category to be judged. Handle them as two separate labels in your code.